Which figure belongs in the slide for the product lead? A developer has finished tuning a code-review bot on the Claude API and holds two results. On the pull requests she read while iterating, the score went from 62 to 88. On the test set, it went from 64 to 73.

In the `/claude-api hillclimb` workflow, which improves a Claude-powered app iteratively against a fixed eval, the number that matters at the end is the test-set delta versus the starting point. The delta is the difference between the final score and the starting score, here 9 points.

The 26-point gain on the cases she read is part of the process, not the result. Those pull requests guided her edits, so scoring on them means scoring on what she tuned for. She reports the 9-point test-set improvement.